During code review at a chain of veterinary clinics, a senior developer notices that the new cost-labeling script caches only the name of each reporting category and passes that name to every call. The script labels claude.ai projects with clinic codes and also registers new codes.

With Claude Enterprise project tags (beta), each tag key object has two identifiers with separate uses. `key`, such as `cost_code`, is the name sent when setting or removing a project's tags. `id`, such as `tkey_011CApj74oBi3YEPAowfXi4W`, is sent when adding a value to the tag key's list. In the Python SDK, adding a value looks like this:

```python
client = anthropic.Anthropic()

tag_value = client.beta.organization.apps.project_tag_keys.values.create(
    "tkey_011CApj74oBi3YEPAowfXi4W",
    value="CC-4410",
)
```

The script should cache both fields. Everyone in the organization can see tag key names and values, so sensitive information stays out of them.